Hookify rules, written for the hookify plugin in anthropics/claude-plugins-official, draw on three fixed vocabularies.

Event types: `bash` (Bash commands), `file` (file edits), `stop` (completion checks), `prompt` (user input) and `all` (all events).

Condition fields: `command` for bash events; `file_path`, `new_text`, `old_text` and `content` for file events; `user_prompt` for prompt events.

Operators, which set how a condition compares a field with its pattern: `regex_match`, `contains`, `equals`, `not_contains`, `starts_with` and `ends_with`.